**Five levels, two spellings**

`low`, `medium`, `high`, `xhigh` and `max` are the level strings that Claude Managed Agents recognizes when configuring how much effort an agent's model runs at. A level can be written directly as a string, or wrapped as an object like `{"type": "high"}`. Either spelling goes into the `effort` key, which lives inside the agent's `model` object:

```json
{"model": {"id": "claude-opus-5-6", "effort": {"type": "high"}}}
```